**Q: I copied a `for await` example for streaming Claude in TypeScript, and it has two nested type checks before it reaches any text. Is all that required?**

Only if you iterate over the events yourself. That is the manual route in the Anthropic TypeScript SDK: pick out `content_block_delta` events (incremental content updates), then confirm the delta is text.

```typescript
for await (const event of stream) {
  if (
    event.type === "content_block_delta" &&
    event.delta.type === "text_delta"
  ) {
    process.stdout.write(event.delta.text);
  }
}
```

The simpler route is the `text` event on the same stream from `client.messages.stream()`. Its callback receives just the delta string, with no event object to inspect:

```typescript
stream.on("text", (delta) => process.stdout.write(delta));
```

When text is all you are after, prefer the second form.